**Q: What does `user_profile_not_billable` mean when I charge a Claude API request to a linked customer?**

One possible meaning is that the customer's Claude organization can't be billed. An organization with no billing set up is an example. The error belongs to Linked billing, the beta feature in which a request with `billing_policy` set to `{"type": "billing_policy", "bill_to": "user_profile"}` is charged to the organization connected to the named user profile.

The request was refused, and the Claude API did not bill you in the customer's place. On `/v1/messages`, the code appears in `error.details.error_code`. If you hit it while testing, remember that the test customer must pay Anthropic directly, through invoiced billing or credit that can pay for these requests.